**One failed command stops a whole Claude Code skill**

A Claude Code skill can gather live data through dynamic context injection, where shell commands run before the content goes to Claude:

```markdown
- PR diff: !`gh pr diff`
- PR comments: !`gh pr view --comments`
```

If one of these commands fails, the skill doesn't load with a gap in it. Claude Code abandons the invocation as a whole, so none of the skill's text is delivered to Claude on that run. The abort is reported as `Shell command failed for pattern "..."`, with the failed command's output included.